`/journal-entry` is a command in the Finance plugin for Claude, a plugin for finance and accounting workflows. The command prepares four kinds of entries: accruals, fixed asset entries, prepaids and payroll. Each is prepared with proper debits and credits. As with everything the Finance plugin produces, the listing says the output should be reviewed by qualified financial professionals before use in reporting or filings.